Thinking is no source of new information for Claude. The Claude API feature covers the work Claude does before answering, and that work adds no facts that Claude lacks. Simple tasks also get little from it. A lookup or a short label sees only a small gain, and Claude thinks little about such requests. The benefit lies mainly in tasks whose answers depend on steps.